A plant manager skims long reports between meetings and could easily miss that something is waiting on her answer. The `data-consolidate` skill in Claude for Manufacturing puts pending decisions first. Each normalization (a proposed key correction) still awaiting a yes leads both the reply and the report, without replacing either, in a bold block headed **DECISION REQUIRED: APPROVE OR REJECT**.

The block gives:

- the exact pair, such as `4471B` to `PN-4471-B`
- why it is proposed and its limits
- the rows and quantities it touches
- what approving and what rejecting each do
- the reply asked for

Questions with no automatic fix, which are orphans, duplicates and missing units, are never folded into the block, and approving the block resolves none of them. The full report keeps every section it had.